**The trouble with bundling history-edit repairs**

Shipping three repairs in one change leaves two problems: a bad repair cannot be backed out cleanly, and a shift in the measurements cannot be traced to its origin. This matters when stopping a Claude API harness from rewriting history that models with preserved thinking, such as Claude Haiku 5.5, check `thinking` blocks against. Each repair therefore ships separately and counts as correct once its own line vanishes from the `prefix_diff.py` output for the request pair where the conversation first broke. The practice is summed up as one cause per diff.